# Design note: one refusal-retry service across several clouds

Our service calls Claude through the Messages API on more than one platform. After a refusal it retries on another model and redeems fallback credit, a beta token that discounts the retry's prompt caching. Model support varies, so the service needs a list per platform.

**Broadest coverage.** Ten models are in the beta on the Claude API, on Microsoft Foundry (hosted on Anthropic), and on Claude Models on Google Cloud in both its Anthropic managed and Google managed forms. They are Claude Fable 5.2, 5.1 and 5; Claude Mythos 5.2 and 5.1; Claude Opus 5.6, 5.5 and 5; and Claude Sonnet 5.6 and 5.5.

**Claude Platform on AWS.** Support covers Claude Fable 5.2, 5.1 and 5; Claude Opus 5.6, 5.5 and 5; and Claude Sonnet 5.6 and 5.5. The list names no Claude Mythos model, so our configuration shouldn't expect credit for one there.

**Bedrock needs two entries.** Amazon Bedrock (bedrock-runtime) supports three models: Claude Fable 5.2, Claude Opus 5.6 and Claude Sonnet 5.6. Amazon Bedrock supports six others: Claude Fable 5.1, Claude Fable 5, Claude Mythos 5.1, Claude Opus 5.5, Claude Opus 5 and Claude Sonnet 5.5.

**Identity.** Workspaces don't exist on Amazon Bedrock (bedrock-runtime included) or on Claude Models on Google Cloud (Google managed). A token issued there is bound to the caller identity. The retry worker on those platforms will therefore run under the same identity that sent the refused request.

**Header.** We send `fallback-credit-2026-07-01` on both requests, because every platform named above accepts it.